**Total seats: check before inviting staff**

Total seats, listed under Organization settings > Organization and access in Claude Team and Enterprise organizations, shows the seat count that an admin should check before sending invitations. The check matters because an invitation takes up a seat the moment it is sent. During the rollout of an AI use policy that says "use our account, not personal ones," the admin should invite every staff member there is a seat for, including those who never asked for access.